A developer running a math tutoring chat wants to know how large each conversation has grown before sending the next student question. Her script adds up every stored character, including Claude's earlier reasoning, and she is unsure whether that reasoning belongs in the total.

Claude's token counting endpoint (`client.messages.count_tokens` in the Python SDK) settles this per model. Thinking blocks are the content blocks that hold Claude's reasoning in an assistant turn. For blocks from previous assistant turns, the result depends on what the model retains. On models that keep all prior turns, those blocks count toward input tokens. On models that keep only the last turn, the API strips them, so they add nothing to the count.

She should pass the conversation with its thinking blocks in `messages`, set `model` to the ID she uses in production, and read `input_tokens` from the response.